**Sharing one setting across several Ruby tools**

When many tools in an Anthropic Ruby SDK project need the same property, such as `strict: true`, put it on a base class that inherits from `Anthropic::BaseTool` and have the tools inherit from that. Each subclass begins with the parent's options, and whatever it declares is merged in, just as a second declaration in one class is. This works because of how `tool_options` builds up its values.

```ruby
class StrictTool < Anthropic::BaseTool
  tool_options strict: true
end

class Calculator < StrictTool
  doc "i am a calculator and i am good at math"
  input_schema CalculatorInput
  tool_options cache_control: {type: :ephemeral}
  # sent with both strict and cache_control
end
```